**Need to revoke an old environment key on self-hosted Managed Agents. I don't have its ID. How?**

Look it up with `list-keys` in `cma-server-admin`, the self-hosted Claude Managed Agents admin CLI at the top of the release archive. It takes the same `-base-url`, `-env`, and `-key-file` flags as `mint-key`. Then pass the ID to `revoke-key`:

```bash
echo "$ANTHROPIC_API_KEY" | ./cma-server-admin list-keys \
  -base-url http://127.0.0.1:8400 -env env_01595EKxaaTTGwwY3kyXdtbs -key-file -

echo "$ANTHROPIC_API_KEY" | ./cma-server-admin revoke-key \
  -base-url http://127.0.0.1:8400 -env env_01595EKxaaTTGwwY3kyXdtbs \
  -key-id etok_01AbCdEfGhIjKlMnOpQrStUv -key-file -
```

Substitute your own IDs. `ANTHROPIC_API_KEY` holds the server API key, and the local address requires a port-forward. Wait until no worker uses the old key, since a worker on a revoked key gets a `401` error and drops its session.